Apollo's messaging templates, the pre-built sales templates in its sales engagement platform, all use Claude for dynamic content generation, according to Anthropic's customer story. Examples include a cold outreach template and a re-engagement sequence. The aim of generating the content with Claude is that each message feels personalized rather than templated. Claude 3.5 Haiku is the model that the story credits with producing Apollo's AI-driven outbound messages.